**Three tests for a new row: present, plausible, consistent**

The row spot-check in `/claude-api hillclimb` runs before the user is pointed at a round's report. It covers the status table and, when the full viewer `build-report.mjs` is in use, the report's Summary tab too. Every metric column and every perf (performance) column has to be present, plausible and consistent with the change made in that round. The claude-api skill classifies a column that did not move the way the change predicts as a runner bug and not as a finding.